A junior sysadmin at a game studio has the Claude Desktop on 3P configuration window open (**Developer > Configure Third-Party Inference…**), with **Inference provider** set to **Claude API**. His lead told him that people should log in with their own Console accounts, but he sees no option with that wording under **Credential kind**.

The one he wants is **Interactive sign-in**, which corresponds to Claude Console sign-in. The other two values map to the remaining approaches. **Static API key** is for a fixed key, typed into the **Claude API key** field; such a key sits on every device and can access files uploaded to its Console workspace, so it belongs in a workspace used for nothing else. **Helper script** is for a credential helper, an executable that fetches a short-lived credential, and he would enter its full path.